Lena, a freelance web developer, has two recurring chores in Claude Code: comparing an old script with its rewrite, and checking that two configuration files agree. The filenames never change, so she doesn't want to type them every time.

Slash commands, the Markdown prompt files that Claude Code runs, include a file's contents with `@` followed by its path. The command-development skill in Anthropic's plugin-dev plugin shows that one prompt can hold several such references:

```markdown
Compare @src/old-version.js with @src/new-version.js
```

It also shows static references, which name known files directly and need no arguments:

```markdown
Review @package.json and @tsconfig.json for consistency
```

In the skill's examples, the first prompt goes on to ask for breaking changes, new features and bug fixes. The second checks that the TypeScript version matches, dependencies are aligned and the build configuration is correct.